**Who chooses when an approved Claude plugin goes live**

The moment a plugin is published in Claude is chosen by its developer, on the condition that the plugin has already been approved. Approval and publication are thus separate steps for a plugin, which is a package of MCP connectors, Agent Skills, or both. This is how Anthropic's directory submission portal for the Claude directory works, as described on September 25, 2026.